Before launch, the developer of a ski-resort booking agent on Claude Fable 5.1 wants predictable behavior when stored conversations get altered. In staging, an altered history should fail loudly. During a live demo, the invalid pieces should be discarded.

The pieces in question are thinking blocks. The Claude API runs a prefix check that passes a thinking block only while the system prompt, tool list and all earlier messages are unchanged. A failed check might or might not result in a 400 error.

The setting `thinking.block_binding.prefix_mismatch_behavior` lets the developer choose, and it requires the beta header `thinking-binding-controls-2026-08-01`. The value `"error"` makes the API reject the request with a 400 error, which suits staging. The value `"drop_block"` makes the API drop the invalid blocks, which suits the demo.